A Python script that asks Claude Opus 5.5 for a long piece of writing can request quicker token output without leaving the regular Messages call:

```python
import anthropic

client = anthropic.Anthropic()

response = client.messages.create(
    model="claude-opus-5-5",
    max_tokens=4096,
    speed="fast",
    messages=[
        {"role": "user", "content": "Write a tutorial on binary search trees"}
    ],
)

for block in response.content:
    if block.type == "text":
        print(block.text)
```

The answer is read by walking `response.content` and keeping the `"text"` blocks. The line `speed="fast"` is what selects fast mode, which has premium pricing. Microsoft Foundry requests omit that argument and go to a fast mode deployment.